Tracking orders and inventory on a dashboard, saving leads through a landing page's signup form, and giving clients a customer portal to sign in to are all tasks a user can ask Claude to handle. Two more are building and publishing a business website, and adding a database so that an app remembers what users enter. These five appear as sample requests on the Claude marketplace page for the Macaly Cloud plugin.